Two colleagues at a logistics software company see the same webinar listing and wonder who should watch it. One is a product manager still deciding which AI model to adopt for a new tool. The other is an engineer whose Claude-based feature is already live.

Anthropic's webinar "Building Products on Claude Opus 4.7" is meant for both of them. Anthropic says the session serves people "evaluating Claude for your product or already building on it." It offers practitioner-level insights, meaning lessons from people who do the work themselves. They come from two teams, Solve Intelligence and Blitzy, that run Claude in production.

The product manager can listen for what the teams say makes the model capable for their use cases. The engineer can focus on the challenges they navigated and their design decisions. Both can watch it on demand on claude.com.